**I assumed a Claude Code skill only ran when I typed its slash command. Is that right?**

Not by default. Any Claude Code skill can be started from two sides: you can type `/skill-name` to invoke it directly, and Claude can load it automatically when it's relevant to the conversation. If you want only one of those, two fields in the frontmatter (the YAML block at the top of `SKILL.md`) narrow it down:

- `disable-model-invocation: true` keeps Claude from invoking the skill on its own, and you can still invoke it.
- `user-invocable: false` leaves invocation to Claude only.

The behavior you were expecting, where Claude doesn't start the skill unprompted, comes from the first field.